# How to Add and Remove Connectors in the Claude Desktop Code Tab

A connector is an MCP server with a graphical setup flow. After you connect one, Claude works with your tools directly, for example by reading your calendar, sending messages, or creating issues.

These steps apply to a local or SSH session in the **Code** tab of Claude Desktop with a Claude account.

## Add a connector

1. Click **+** next to the prompt box. You can do this before the session starts or while it is under way.
2. Look at what the menu offers and open the connector directory:
   - If you see **Add connectors**, select it.
   - If you see **Connectors**, select it and then select **Browse connectors**.
   - If neither entry is there, click **Plugins** in the sidebar. The directory there lists connectors and plugins together.

## Check what is configured

Ask Claude in the session. A message such as "Which connectors are configured here?" is enough.

## Manage or disconnect a connector

1. In the sidebar, click **Customize** or **Plugins**.
2. Open the **Connectors** tab.
3. If no **Connectors** tab appears, look in the **Your plugins** section, which is where your connectors are in that case.

Adding starts from the **+** button beside the prompt box when its menu has a connector entry, while disconnecting always starts from the sidebar.